Clickable regions in a sewing-pattern viewer sit slightly too high, and the gap grows toward the foot of the page. The developer knew Claude works in 28-pixel steps, so she rounded the height up to 1316 and divided by that.

Claude does pad every image sent to the Claude API, resized or not, up to the next multiple of 28 pixels on the bottom and right edges. A 1075×1520 scan that a standard-tier model resizes to 924×1307 becomes 924×1316. The padding is empty, and page content occupies only the resized region.

Normalizing or rescaling must always use the resized dimensions. Dividing by the padded ones scales coordinates by a small amount. In Python:

```python
x_frac = x / 924
y_frac = y / 1307  # resized height, not the padded 1316
```

Here only y drifted, because 924 is already a multiple of 28.